Getting an unanswered issue back into the queue without losing earlier messages takes a single follow-up message. A Claude or Console user writes it in the conversation they already opened with Anthropic support, and the request returns to the queue carrying its full history. It makes no difference whether the follow-up is typed in the support messenger or sent as a response in the email thread.